**Q: I assumed I should add `output_tokens_details` on top of `output_tokens` to get the billed output total in the Claude beta Messages API. Is that how it works?**

No. In the `BetaUsage` object, `output_tokens` is already the inclusive, authoritative total used for billing, so nothing from the details should be added to it.

`output_tokens_details`, a `BetaOutputTokensDetails` object or null, is a read-only breakdown of those output tokens by category, provided for observability. It can show, for example, how many of the billed output tokens were spent on internal reasoning that may have been summarized before being returned to you. Use `output_tokens` for the billed total and the details to understand what makes it up.